HIPAA eligibility on Claude Platform extends to changing system instructions in the middle of a Messages API conversation. A request to `/v1/messages` does this by carrying a message whose `role` is `"system"` at the point where the new instruction starts to apply. The name of the feature is mid-conversation system messages, and its data handling status under HIPAA is listed as eligible.